While debugging a shipment-tracking agent on Claude Managed Agents, a developer points it at a test endpoint that repeats every request header in its reply. The carrier's real API key shows up in the agent's output. He is surprised, because the key lives in a vault, the credential store whose secrets are kept out of the sandbox where agent code runs.

The vault worked as designed. Anthropic-side proxies inject a credential after the request leaves the sandbox, so the remote service receives the real value. Responses travel back into the sandbox unredacted. When a service echoes request headers, or returns the secret some other way, code in the sandbox can read it.

The fix is to allow only trusted hosts. On an `environment_variable` credential, he drops the echo endpoint and limits the hosts that can receive the secret:

```json
"networking": {
  "type": "limited",
  "allowed_hosts": ["api.carrier.example"]
}
```